**Delivering an MCP task's status after a Claude Code session resumes**

A person can exit Claude Code while a remote Model Context Protocol (MCP) server's task runs and resume the session later. The status request that follows the resume doesn't travel over the connection that started the work, because Claude Code asks on a new one. For the server to respond, it must still recognize the task's identifier there. Server authors meet this requirement by keeping each `taskId` answerable across connections.